**Reading and fixing "Stopped an OAuth request" in Claude Code**

Both forms of Claude Code's `Stopped an OAuth request` message put the address that sent the redirect first. In this example, that address is `https://auth.example.com`:

```text
Stopped an OAuth request: https://auth.example.com redirected it more than 5 times. Ask the owner of https://auth.example.com to fix those redirects.
```

Contact whoever runs that first address, such as the MCP server's operator, and ask them to remove or fix the redirect. Afterward, try again from `/mcp`.